A podcast script editor runs experiments, and its feature-flag service decides anew for each request which beta headers and reasoning settings to use. The team now wants long editing sessions to upload only the latest message.

Message threads, a Messages API beta enabled with the `message-threads-2026-08-12` header, hold the conversation on the server briefly so each turn stays small. They also require certain fields to stay identical on every request of a thread:

- `model`, `tool_choice`, `thinking`
- `mcp_servers`, apart from each server's authorization token
- `context_management`, `output_config`
- the `skills` in `container`
- top-level `cache_control`
- the set of `anthropic-beta` values

The editor should therefore evaluate its flags once, when the session opens, save the result, and reuse it each turn. A flag that flips one of these fields mid-session produces a 400 `thread_fingerprint_mismatch`.